**Q: Can I create or delete plugin marketplaces for my organization from the Anthropic Python SDK, or only look at them?**

You can read and update them, but the Anthropic Python SDK has no create or delete method for plugin marketplaces. The beta resource is `client.beta.organization.plugin_marketplaces`. For a single marketplace, `retrieve(marketplace_id, **params)` sends a GET and `update(marketplace_id, **params)` sends a POST, both to /v1/organizations/plugin_marketplaces/{marketplace_id}, and both return a `BetaPluginMarketplace`. To list marketplaces, `list(**params)` calls GET /v1/organizations/plugin_marketplaces and returns `SyncPageCursor[BetaPluginMarketplace]`. The ID argument is named `marketplace_id`.

```python
marketplaces = client.beta.organization.plugin_marketplaces
page = marketplaces.list()
marketplace = marketplaces.retrieve(marketplace_id)
marketplace = marketplaces.update(marketplace_id, **params)
```